# Choosing between custom tools and the MCP connector

An operations assistant built on the Claude API must look up orders and file tickets. Claude Platform has two features that give Claude tools, and the choice depends on where the tool lives.

**The logic lives in your codebase: use custom tools.** Claude never executes a custom tool itself. It asks for the call, your code runs it, and your code returns the result. An order lookup written as a function in your own service fits this model.

**The tools are already on a remote MCP server: use the MCP connector.** The connector links Claude to remote MCP servers so that Claude can call the tools they offer. You do not run an MCP client of your own. A ticketing system reachable through a remote MCP server fits here.

Two other features are sometimes reached for by mistake, since they concern the response and not the tools.

| What you need | Feature |
| --- | --- |
| Your own code executes what Claude requests | Custom tools |
| Claude calls a remote MCP server's tools | MCP connector |
| The reply follows a JSON schema you supply | Structured outputs |
| Control over the tokens spent on a reply | Effort |

If the real goal is a machine-readable order summary, structured outputs addresses it directly by making Claude's response follow the JSON schema you give. If the concern is token use, look at effort. It controls how many tokens Claude spends on a response, and it is a trade: more token efficiency costs thoroughness.